**If a token has no dollar value, does the TRES/DeBank discrepancy report show empty parentheses where the price would go?**

It does not. The tres-asset-balance-validation skill in the TRES Finance plugin for Claude Code omits a null or missing fiat value entirely, so no empty parentheses appear. When a fiat value exists, it is shown in parentheses next to every token amount, as in `846,492.356 ($17,562.21)`, and next to every delta percentage (the gap between the TRES and DeBank amounts), as in `5.33% ($81.21)`. The format is `($X,XXX.XX)`, always with 2 decimal places and comma-separated thousands.